Yesterday's Claude Code session changed several files, and a research programmer wants to see which tool calls were made. He set up no logging and would also like to find past sessions easily from now on.

Claude Code logs everything to transcript files, which gives visibility into tool calls and responses without any setup. Every hook, meaning a command run automatically on an event, receives a `transcript_path` field pointing to a JSONL file with the full session history.

A SessionStart hook, which fires when a session begins or resumes, can record where each transcript lives:

```json
{
  "hooks": {
    "SessionStart": [
      {
        "hooks": [
          {
            "type": "command",
            "command": "jq -r '\"Session: \" + .transcript_path' >> ~/.claude/sessions.log"
          }
        ]
      }
    ]
  }
}
```

Here jq reads `.transcript_path` from stdin and appends it to `~/.claude/sessions.log`.